**`compact_20260112`: only the latest result counts**

The `compact_20260112` edit on the Claude Messages API compacts at a token threshold and produces a `compaction` block. For async tools, check each call's latest result before that block. If it has `status: "running"`, the call is still running at the block, and the earlier messages have to stay, even once the call ends. While they're present, the call takes its later results as usual, whether the block holds a summary or not. Remove them, and a request with a later result of that call returns a 400 error.